Someone who sets up automated Claude Code work from the terminal doesn't have to recreate it to see it in a browser. The web, the Desktop app, and the CLI can each create the same kind of saved cloud job, and whichever one you use, the job appears in the other two as well. These jobs are Claude Code cloud scheduled tasks, known earlier as routines. They are a research preview feature, so their behavior, limits, and API surface may change.